Two publishes failed for Henrik in one afternoon. The first page came from an old report with garbled characters in it. The second used a file whose path named the office file server.

Henrik was publishing Claude Code artifacts, the live web pages Claude Code puts at a private URL on claude.ai, and he hit two separate rules. Claude publishes an artifact page as HTML, and publishing fails if the page doesn't decode as text or contains the replacement character `U+FFFD`. He needs to remove any `U+FFFD` characters and make sure the page is readable text.

The second rule concerns location. A source file at a path that names a network host is refused without being read, although Windows has an exception for mapped drives. Copying the file to a path that names no network host avoids that refusal.